# Questions from a first week with Claude Managed Agents

**I sent `"effort": "high"` and got something else back. Did the API change my setting?**

The level is the same, and only its notation differs. When you create or update an agent, `effort` may be sent as a string, but the response echoes it as an object such as `{"type": "high"}`. The response also fills in default values for any `model` fields you omitted, so the returned object can have more fields than the one you sent.

**How do I turn on fast mode?**

Write the agent's `model` as an object and add `speed`, the same way you would add `effort`:

```json
{"id": "claude-opus-5-5", "speed": "fast"}
```

The setting applies only to a model that has fast mode.

**I already use `inference_geo` with the Messages API. Is it set the same way here?**

The name matches, but the position does not. A Messages API request carries `inference_geo` as a top-level parameter. Managed Agents always expects it inside the `model` object and never at the top level, even though `model`, `system` and `tools` are themselves top-level agent fields.

**Can one session use a different geography from its agent?**

Yes, if you decide at creation time. The pin, meaning the `inference_geo` value that fixes where model requests are served, is controlled in two places: on the agent, or in a `model` override supplied when the session is created. The override can set the pin or clear it, and it affects that session only.

**Can I switch geography halfway through a conversation?**

No. A session keeps the pin it started with for its entire lifetime, so a different pin requires a new session.